**Telling whether Claude made an artifact export**

To separate exports that Claude carried out from exports that started on an artifact's page or in its code, read the export records in the Claude Compliance API activity feed, `GET /v1/compliance/activities`. A record of type `claude_artifact_exported` for an export by Claude contains this pair:

```json
"type": "claude_artifact_exported",
"acted_through": "claude_tool"
```

In such a record, `actor` identifies the person on whose behalf Claude worked, or the agent Claude acted as. Page and code exports carry `acted_through` as null rather than omitting it, because the field always appears. Its listed values also include `unspecified`, and the list may grow.